**Am I right that the Zoom plugin includes an example for downloading recordings automatically when Zoom sends an event?**

Yes. For event-driven Zoom integrations, the `build-zoom-rest-api-app` skill in the Zoom plugin of Anthropic's knowledge-work-plugins repository offers two examples. The one you have in mind is the Recording Pipeline (`examples/recording-pipeline.md`), which auto-downloads recordings via webhook events. The other is the Webhook Server (`examples/webhook-server.md`), an Express.js server with CRC validation. The skill lists both under its heading for building event-driven integrations.